The policy-monitor skill in the privacy-legal plugin (GitHub repository anthropics/claude-for-legal) explains its REQUIRED update label with a hypothetical case. A privacy policy says "we collect name, email, and payment information" and is silent on location. A PIA, or Privacy Impact Assessment, then approved the collection of location data. The skill treats this as a REQUIRED update because the company is collecting data that it hasn't disclosed.